`"stop_reason":"tool_use"` marks a streamed Claude Messages API response that ended in a tool call. It appears in the `message_delta` event near the end of the stream, and `message_stop` comes after it. The opening `message_start` event cannot supply this information, because its `stop_reason` is `null`. In this excerpt from a `get_weather` stream, `usage.output_tokens` shares the event.

```sse
event: message_delta
data: {"type":"message_delta","delta":{"stop_reason":"tool_use","stop_sequence":null},"usage":{"output_tokens":89}}

event: message_stop
data: {"type":"message_stop"}
```